**Q: My understanding is that a Zoom App doesn't have to commit to one OAuth flow and can pick between in-client and web redirect when it runs. Is that correct?**

Yes. The migration guide in the zoom-apps-sdk skill of the Zoom plugin for Claude shows exactly that pattern. The app gets the list of supported APIs from `zoomSdk.getSupportedJsApis()`. If `supportedApis` includes `'authorize'`, it is safe to use In-Client OAuth through `zoomSdk.authorize({...})`. If it doesn't, the app falls back to web redirect OAuth, which the example does by sending the user to `/install`.

```javascript
const { supportedApis } = await zoomSdk.getSupportedJsApis();

if (supportedApis.includes('authorize')) {
  // Safe to use In-Client OAuth
  await zoomSdk.authorize({...});
} else {
  // Fall back to web redirect OAuth
  window.location.href = '/install';
}
```

The check is needed because API availability varies between Zoom client versions.